Consider three jobs in a Claude Console organization: reading organization-wide activity events, managing service accounts and federation, and inviting a new member. No single admin credential does all three by default. The events come from the Compliance API's Activity Feed, which only a Console Admin API key reads. Service accounts and federation require a token with the `org:admin` scope. Inviting members is a sensitive action, and by default that also falls to the `org:admin` token.